**Annotated command: storing the connect token of a Claude Enterprise MCP tunnel**

The tunnel client in a Docker Compose deployment of a Claude Enterprise MCP tunnel presents a connect token to Anthropic. That token has to be in `data/connect-token` before the containers come up. Run this in bash or zsh from the deployment directory:

```bash
(
  sudo -v && printf 'Connect token: ' && read -rs TOKEN; echo
  [ -n "$TOKEN" ] && printf %s "$TOKEN" |
    sudo install -m 0400 -o 65532 -g 65532 /dev/stdin data/connect-token &&
    sudo ls -l data/connect-token
)
```

| Piece | Effect |
| --- | --- |
| `read -rs TOKEN` | Takes the token at a silent prompt |
| `[ -n "$TOKEN" ]` | Writes nothing when the input is empty |
| `-m 0400` | Sets the file mode to `0400` |
| `-o 65532 -g 65532` | Sets the owner and the group to `65532` |
| `ls -l` | Prints a listing that should carry the current time and a size above zero |

Once the listing looks right, `docker compose up -d` in the same directory starts the stack. Acceptance of the token shows up in the `tunnel-client` log as `relay authenticated`, with your route names listed. That line speaks only to the token. The domain and the certificate stay unproven until a real tool call goes through the tunnel.

The new file joins other secrets in `data/`: the TLS key and, unless you use your own server certificate, the CA key. The directory therefore belongs under your file-permission and encryption-at-rest controls, and Docker access counts as root access. Keep an encrypted backup, and renew it after each new token or CA.